While porting a wine-pairing suggester to Claude Opus 5.6, a developer deletes the reasoning setting from the request, expecting the model to answer without deliberating. Responses still come back with `thinking` blocks, and he suspects a stale deployment.

Nothing is stale. On Claude Opus 5.6 the Messages API accepts two thinking configurations: leave out `thinking` (`Thinking` in C# and Go), or set its type to `"adaptive"`. Adaptive thinking is on in both cases, and anything else can return a 400 error. What reduces thinking is the effort level, which controls how much the model thinks. In Python:

```python
client.messages.create(
    model="claude-opus-5-6",
    max_tokens=16000,
    thinking={"type": "adaptive"},
    output_config={"effort": "low"},
    messages=[{"role": "user", "content": "..."}],
)
```

Dropping the `thinking` line from this call leaves adaptive thinking on just the same.